On a train with patchy Wi-Fi, a developer runs `claude update` and gets `Failed to install native update`, followed by a longer line he doesn't recognize:

```text
The connection dropped while downloading the update (attempt 3/3: aborted). Check your network — proxies sometimes cut off large downloads.
```

Claude Code is telling him that the link to the download server closed partway through fetching the binary, and that retrying did not rescue the transfer. The parenthetical part carries two details: which attempt failed, here the third of three, and the network error underneath, here `aborted`.

`claude install` can produce this message too. The `Failed to install native update` prefix is what `claude update` puts before it. His first step is to run `claude update` again.